`--host-config-snapshot <mode>` selects where the Claude Code self-hosted runner stores the snapshot of the host config directory that it takes at startup and seeds each session from. The two modes are `disk`, the default, and `memory`. The environment variable is `SELF_HOSTED_RUNNER_HOST_CONFIG_SNAPSHOT`. The flag requires Claude Code v2.1.271 or later. The runner executes Claude Code cloud sessions on your hosts; self-hosted environments are in public beta on Team and Enterprise plans.

```bash
claude self-hosted-runner --environment-secret-file /etc/runner/secret \
  --host-config-snapshot memory
```